**Worked example: a scheduling tool that comes and goes (Anthropic Ruby SDK, beta tool runner)**

An assistant books calls, but it can look for free slots only while a calendar is connected. Swapping `tools:` mid-conversation would miss the prompt cache for everything already sent, so the program uses `#add_tools` and `#remove_tools`, which send the change as a message and leave `tools:` untouched. They rely on the `inline-tools-2026-09-15` beta, which the caller must pass because the runner does not add it.

`GetTime` and `FindFreeSlots` are the application's own `Anthropic::BaseTool` subclasses, and `calendar` is its own object.

```ruby
runner = client.beta.messages.tool_runner(
  model: "claude-sonnet-5-6",
  max_tokens: 1024,
  betas: ["inline-tools-2026-09-15"],
  messages: [{role: "user", content: "Find a slot for a 30 minute call with Sam next week."}],
  tools: [GetTime.new]
)

find_free_slots = FindFreeSlots.new
runner.each_message do |message|
  runner.add_tools(find_free_slots) if calendar.just_connected?
  runner.remove_tools(find_free_slots) if calendar.just_disconnected? # or by name: "find_free_slots"
end
```

`#each_message` runs its block after each response from Claude, which suits triggering actions like these.

On connection, the full definition of `find_free_slots` is sent, and the tool is callable from the request that carries it. Had a tool of that name existed, the new object would replace it immediately, even for a call already made in the current message.

On disconnection, the runner stops running the tool straight away. A call to it in the message being handled gets the "not found" error result, and the tool remains removed until it is added again. Removing a server tool would only inform the model.

All changes made in one pass through the block leave together, in order, as a single `role: :system` message right after that turn's tool results. Changes made before the first request follow the initial messages. After a paused turn (`pause_turn`), that turn is sent back as it came and the changes go with the following request.